The wording of a request is only part of what shapes an AI's output, because the way a scientist works with the AI counts just as much. Seven habits address this. They are not tied to one task or one AI tool, and they keep the scientist in control of the work and the decisions while improving results. Learners meet them in AI Fluency for Scientists (beta) on Claude Academy, under the title "Build good habits for working with AI".